Billing for the Claude API's beta `fallbacks` parameter has two parts when a model declines mid-stream. The declined attempt is charged at normal rates. The rescue, meaning the re-run of the same request on the fallback model inside the same call, is charged at that fallback model's own rates, and cache repricing is applied automatically. These terms describe a mid-stream decline; a decline before any output is covered by separate refusal billing rules. The parameter is recommended by default for `claude-fable-5-2`.